Editing a custom role on a Claude Enterprise plan starts in Organization settings > Roles, where the admin clicks the role to change. The name and groups can be updated, and capabilities, permissions, connectors and models can be adjusted as needed. Clicking "Save role" stores the changes. Every member in a group assigned to the role is affected. The update may take up to 15 minutes to take effect, and members may need to refresh their browser.